The Common Room plugin's `Me` context guide tells Claude to personalize outreach and briefings with the user's name, title and role. These details come from the profile in `Me`, the Common Room object that represents the currently authenticated user. The guide offers two examples: referencing the user's territory in a weekly brief, and using the user's name in drafted emails.